No setting needs to be switched on to get caching for advisor consultations in Claude Managed Agents (beta). A developer who knows the advisor server tool on the Messages API (`advisor_20260301`) may look for a `caching` field, but the Managed Agents `advisor` configuration does not have one. When the primary thread consults its advisor model during a turn, the platform handles advisor-side prompt caching automatically.